**Organization settings > Connectors and the Owner's own connection**

**Organization settings > Connectors** in Claude lets an Owner on a Team or Enterprise plan restrict a connector's tools for the organization, including the interactive tools that open the connector's app in a conversation. The tools are found under **Tool permission restrictions** or **Tool permissions** after selecting the connector. If no tools are listed there, the Owner needs to connect the connector with their own account first, and then select **Blocked** for each interactive tool.